**Is there a way to store grading criteria once and point every Claude Managed Agents session at them?**

Yes. Upload the Markdown rubric a single time with `client.files.upload(...)`, keep the file's ID, and use the file form of `rubric` in each session's `user.define_outcome` event, the event that sets the task and how it is graded. Each session still needs its own outcome event, but the event references the file and does not repeat the text. In Python:

```python
rubric = client.files.upload(...)  # once

client.beta.sessions.events.send(
    session_id=session.id,
    events=[{
        "type": "user.define_outcome",
        "description": "Write the weekly sales report",
        "rubric": {"type": "file", "file_id": rubric.id},
    }],
)
```